**Q: Append vs. update on Notion blocks: same body shape, right? I send `type` both times.**

No, the two differ. According to the Notion API reference in the notion-api skill of Anthropic's claude-tag-plugins repository, each element you append must carry `type` and the payload key with the same name:

```json
{"type": "paragraph", "paragraph": {"rich_text": [...]}}
```

When you update an existing block, leave `type` out. The update goes to `PATCH /blocks/{id}` with a body of the form `{<type>: {...}, archived?}`, so for a paragraph you send the `paragraph` key with the new content. An update cannot change a block's `type`. Appending uses a different endpoint, `PATCH /blocks/{id}/children`, which takes a `children` array of at most 100 blocks.